**Model first or toolset first in the computer use demo's web UI?**

Model first. In the web interface of Anthropic's computer use reference implementation (`computer-use-demo` in the claude-quickstarts repository), choose a model that supports `computer_toolset_20260801`, then open the sidebar and select that toolset under **Tool Versions**. The pairing matters because support differs by model. Claude Opus 4.7, Claude Opus 4.6, Claude Sonnet 4.6 and Claude Opus 4.5 support computer use only through the `computer_20251124` tool version, which requires a beta header. Claude Opus 5.5 on the Claude API is the opposite case: it accepts only `computer_toolset_20260801` and returns a 400 error for earlier versions.